**Claude certification: where?**

Anthropic Academy. Anthropic's Claude partners page, at claude.com/partners, has an item titled "Get Claude certified," and it sends readers there with the line "Check out Anthropic Academy to get Claude certified." The certification pointer sits alongside two other entry points on that page: the application to the Claude Partner Network, which is Anthropic's program for partners building an enterprise AI practice, and the Partner Portal, where partners already working with Anthropic log in for resources, templates and playbooks. For certification itself, Anthropic Academy is the destination the page names.